A TypeScript engineer wants the smallest possible example of how an AI model's browser tools connect to a real browser. She would also like to test the plumbing without calling a model at all.

The Browser Toolset Quickstart in Claude Quickstarts (anthropics/claude-quickstarts) is the minimal example of Claude's browser toolset, `browser_toolset_20260801`, and it comes in Python and TypeScript. It has three pieces. A small driver controls one Chromium tab over the Chrome DevTools Protocol (CDP). One script runs that driver with the tool runner. A second script exercises the driver without a model, which covers her testing wish. The project shows the interface and is not production code, so she should treat it as something to learn from.